A researcher who wants to validate a hypothesis through survival analysis at the level of a cohort, to quantify distinct cell types, or to analyze a complex spatial tumor microenvironment has an agent for these jobs available in Claude. Owkin's listing on the Claude marketplace attributes all three uses to HistoPLUS, the agent that the Owkin connector currently powers.